Manage self-hosted environments is the item in admin settings where Claude Code self-hosted environments are set up. These environments, announced by Anthropic in public beta on Aug 6, 2026, run Claude Code sessions on infrastructure the organization owns. At announcement they were off by default and were offered on Team and Enterprise plans.